The Anthropic CLI includes a command called `ant apply`, which manages Claude Managed Agents resources. For any project that has not already adopted Terraform, it is the recommended tool for that job. The alternative is the Anthropic Terraform provider (`anthropics/anthropic`), currently in beta. The recommendation comes with one condition: it covers projects with no existing Terraform usage, so a team starting without Terraform reaches for `ant apply` instead of adding the provider.